**Continuing in the same container with skills loaded**

*Claude built three slides with the `pptx` Agent Skill. Now my user wants a fourth. What must the second Go request contain?*

Use `OfContainers` again, with the container's `ID` beside the same `Skills` slice. The follow-up in the Anthropic Go SDK also repeats the code execution tool and sends the history, including `response.ToParam()` from the first call, ahead of the new message. All of this is non-beta, on `client.Messages.New`.

```go
next := anthropic.MessageNewParams{
    Model:     "claude-opus-5-6",
    MaxTokens: 16000,
    Container: anthropic.MessageCreateParamsContainerUnion{
        OfContainers: &anthropic.ContainerParams{Skills: skills},
    },
    Tools: []anthropic.ToolUnionParam{
        {OfCodeExecutionTool20260521: &anthropic.CodeExecutionTool20260521Param{}},
    },
    Messages: []anthropic.MessageParam{
        anthropic.NewUserMessage(anthropic.NewTextBlock("Create a 3-slide presentation on X")),
        response.ToParam(),
        anthropic.NewUserMessage(anthropic.NewTextBlock("Add a fourth slide")),
    },
}
if response.Container.ID != "" {
    next.Container.OfContainers.ID = anthropic.String(response.Container.ID)
}
```